After Fatima changed a field's type in the still-evolving Model Context Protocol (MCP) add-on she maintains, older clients kept turning it on and then failed in confusing ways. Nothing told either side that they were following different designs.

Experimental and Beta MCP extensions have a signal for this. An extension at either stage that makes a breaking change should add or increment a `revision` string in its settings object, so that peers can detect a mismatch. The extension's identifier stays the same.

Two rules govern how the value is read. An absent `revision` means the initial revision. A peer that receives a `revision` it does not know should not enable the extension. Fatima's first breaking change therefore adds the string, later ones increment it, and implementers should leave the extension off on an unknown value instead of guessing.